Assets are one of the four kinds of files a Claude Cowork skill can include, alongside instructions, references and scripts. A skill is a reusable folder that teaches Claude a specific kind of work, and its assets are the raw materials it draws on to produce real-looking output. Logos, brand templates, slide masters and fonts are all examples of assets.